Suppose a deployment restarts a coding agent while its build job is halfway done, and the saved chat is reopened the next morning. The Claude Messages API raises no objection to the job having been left unfinished. In `messages`, however, the last result for that tool call still carries the status `running`, so Claude might wait on output that nobody will produce. If the application can still retrieve the build's true outcome, it can send that. Otherwise it should close the call. The async tools feature calls this step ending a call early, and it is done with a `failed` result.